**What does the `/compliance-check` command in Anthropic's legal plugin actually do?**

It runs a compliance check on something a business proposes to do: an action, a product feature, a marketing campaign or a business initiative. The check surfaces the regulations that apply, the approvals that are required and the areas of risk. The skill is defined in `legal/skills/compliance-check/SKILL.md` in Anthropic's GitHub repository anthropics/knowledge-work-plugins. It belongs to the Legal Productivity Plugin, which is built for in-house legal teams and designed primarily for Cowork, Anthropic's agentic desktop application. The plugin also works in Claude Code. The skill assists with legal workflows but does not provide legal advice.